# How to order assertion validation for Enterprise Managed Auth

These steps are for developers whose Claude connector supports Enterprise Managed Auth (Team and Enterprise plans), where Claude trades a signed JWT called an identity assertion for an access token at your token endpoint.

**1. Start from existing JWT validation.** Rely on what your authorization server product has built in, or on its vendor's library. Don't write signature verification yourself.

**2. Resolve exactly one workspace.** A workspace is the customer's tenant in your product. If you use tenant IDs and the assertion includes `aud_tenant`, that claim names the workspace. If not, look for the workspace that registered the assertion's `iss`. Zero matches or several matches both mean rejection.

**3. Run ten checks, in this order, on every token request:**

1. Issuer
2. Keys
3. Signature
4. Type
5. Audience
6. Client
7. Subject
8. Time
9. Replay
10. Resource

Issuer comes first for a reason: you confirm that `iss` is exactly one of the workspace's trusted issuer URLs before making any request for keys.

**4. Discover keys from the issuer.** Request `<iss>/.well-known/openid-configuration`, verify that the document's `issuer` is the same as `iss`, and download the key set from `jwks_uri`. The document that a Claude issuer serves isn't a full OpenID Connect configuration, so pull those two fields out yourself. Disregard any key or key URL in the assertion's header. Leave keys unpinned, cache them for as long as the response headers permit, and refetch when a `kid` you don't recognize arrives.

**5. Answer failures with the right error.** A `resource` request parameter that fails gets `invalid_target`. Every other failed check gets `invalid_grant`.